**Test sign-in button: requirements in the Claude Console**

**Test sign-in** sits on a connector's row under **Connectors** on an OAuth app's **Settings** tab, and it opens the test page for sign-up from your connector (beta). The button, or the whole connector, can be absent when:

- Your Claude account doesn't hold both the Console Admin role and a role that manages the listing.
- The listing is unpublished, isn't **Verified**, or has more than one server address.
- **Authentication requirement** on the listing is anything other than **Always required**.
- The connector displays a form in Claude before connecting.